"On" and "Off" look easy to compare, but in Security posture results from Claude Platform's Compliance API they are English display text, held in `current_value` and `desired_state`, and the wording may shift. Programmatic checks belong on the effective settings of the same organization. A robust check skips controls that read no setting, tolerates a missing entry, and does not assume a one-to-one match, because two controls may point at the same entry. The key for this lookup, matched against an entry's `name`, is the control's nullable `setting_name`.